**Q: Which Managed Agents webhooks tell me that a session started running, hit a retry, or got graded?**

Claude Managed Agents webhooks, which are HTTPS POSTs from Anthropic to your endpoint, name the event in `data.type`. Four values cover what you are describing:

- `session.status_run_started` fires when agent execution kicks off. It fires on every transition to `running`, so expect it more than once in a session that stops and resumes.
- `session.status_rescheduled` means a transient error occurred and the session is retrying automatically.
- `session.updated` reports a change to session properties such as the name or configuration.
- `session.outcome_evaluation_ended` fires when the outcome grader finishes one iteration.

Subscribe to each type you want in the Console under Manage -> Webhooks, since an endpoint receives only the types it is subscribed to.